The notes that Claude writes about a user's preferences, projects, and feedback in Claude Desktop on third-party (3P) are Markdown files stored on the device. They are collected in a `memory/` subdirectory, next to a `CLAUDE.md` instructions file. Together, the two make up the app's memory, and both are under `local-agent-mode-sessions/.../memory/` in the application-data directory.